**Custom connector route for testing your own MCP App**

A custom connector is an MCP server added to Claude by its URL, and it is how a developer sees their own MCP App (interactive UI for a tool) render. Give the server a public HTTPS URL, or expose it through a tunnel while iterating. Add it by URL, turn the connector on in a chat, and ask Claude to use the tool; for the quickstart server, ask it to roll dice. Add authentication before hosting the quickstart server for other people, since as written anyone who can reach it can call its tools.